**Q: Fetching my Message Batch results from the Claude API returned HTTP 400 instead of a file. Where do I look to find out the reason, and what codes might show up?**

Read `error.details.error_code` in the response body. For the Retrieve Message Batch results endpoint (`GET /v1/messages/batches/{message_batch_id}/results`), three codes come with HTTP status 400:

- `claude_code_key_creator_not_member`
- `cmek_key_disabled`
- `organization_on_hold`

Because all three share status 400, the status alone won't tell them apart, so branch on the `error_code` value. That list is not exhaustive for failures: like any method, this endpoint can also return the general HTTP errors. Keep these endpoint errors separate in your code from lines in the `.jsonl` file whose `result.type` is `"errored"`, which report the failure of a single request in the batch.